# The MCP client: where it lives and what it does

An application that gives Claude access to outside tools through MCP (the Model Context Protocol) has several parts. There is your own server, which receives questions from users. There are MCP servers, which provide tools, such as an MCP server for GitHub. Between them sits the MCP client.

The MCP client is the communication bridge from your server to MCP servers. Every tool that an MCP server offers is reached through it. When your application needs external functionality, the client takes care of passing the messages and of the protocol details, so your own code does not have to.

Its location matters. The MCP client is held inside your server. Requests to Claude are sent by your server itself, and neither the MCP client nor the MCP server sends them. Your server therefore holds two conversations: one with Claude directly, and one with MCP servers by way of the client.

After a connection is made, the client and the MCP server exchange message types that the MCP specification defines. Two request-and-result pairs are the main ones:

- `ListToolsRequest` and `ListToolsResult`
- `CallToolRequest` and `CallToolResult`

These messages do not depend on how they are carried. MCP is transport agnostic, which means that a client and an MCP server can use different communication methods to talk to each other. Because the message types are standardized, the components keep working together whichever transport lies underneath.